When a Claude Enterprise (claude.ai) organization wants a member logged out of Claude everywhere without removing that person, it can use the Admin API's "sign a member out everywhere" capability. The request is not a removal or a block, since the member keeps their place in the organization and can sign back in. The capability is in beta and is called with a beta header.